The basic streaming loop for custom tools in Claude Managed Agents opens one stream with the TypeScript beta method `client.beta.sessions.events.stream` and awaits each tool call inline. It has known limits: dropped streams and process restarts go unhandled, and a tool error or a failed send stops it. The reference custom tool loop covers all of these cases. That loop keeps each call's state from the session's own events, which lets it reconnect or restart, and it retries failed sends. It needs `@anthropic-ai/sdk` 1.19.0 or later.